**`container.id` after `pause_turn`**

The container ID must accompany any Claude Messages API request that continues an Agent Skill operation after a `pause_turn` stop reason, which marks a long-running operation that the API paused. It belongs in the same `container` object as the Skills. Omitting it makes the request run in a new container, and files from earlier in the turn are lost. In the Anthropic Python SDK, with `response` being the paused response:

```python
container = {
    "id": response.container.id,
    "skills": [{"type": "anthropic", "skill_id": "xlsx", "version": "latest"}],
}
```